`access_policies` is the IAM-shaped successor to `disabled_features` in the Claude Office add-in's configuration. It is a JSON array of allow/deny statements that gate add-in features. Everything `disabled_features` covers is covered here too, with the addition of conditions, allowlists and per-statement attribution. Building a policy usually involves fetching sensitivity label GUIDs from Purview, so the recommended route is the guided access-policies command in the claude-for-msft-365-install plugin, whose result is then passed as one more manifest key.